Core metrics are enough for most comparable company analyses, so sector-specific columns belong only where they are critical. When they are relevant, the options by industry are: Asset Turnover, Inventory Turns and Backlog for manufacturing; R&D/Revenue, Pipeline Value and Patent Timeline for healthcare; GMV, Take Rate and Active Buyers for e-commerce; ROE, Net Interest Margin and Efficiency Ratio for financial services; and ARR, Net Dollar Retention and Rule of 40 for software/SaaS. This five-industry list of optional additions comes from the comps-analysis skill in the market-researcher plugin of Anthropic's financial-services repository.